`onEngagementContextChange` and `onEngagementStatusChange` drive the last two steps of the agent notes app scenario for Zoom Contact Center, described in the Zoom plugin's contact-center skill in Anthropic's knowledge-work-plugins repository. On `onEngagementContextChange`, the app swaps its UI state to the selected engagement. When `onEngagementStatusChange` reports `end`, the app finalizes or clears the draft for that engagement. The app is built on the Zoom Apps SDK and stores its notes by `engagementId`.